**Q: What fields come back on a plugin version in the Claude Enterprise Plugins API? I'm building a release history screen and want to show who shipped each build and why.**

A version object gives you both. Its `created_by` field identifies who uploaded the version, and `release_notes` holds the text supplied with the upload, which claude.ai also shows in its version history.

Six further fields mirror what the plugin object reports for its served version (the one members get): `display_name`, `description`, `manifest_version`, `content_scan`, `components` and `reach`. On a version object they describe that particular version. An excerpt looks like this:

```json
{
  "type": "plugin_version",
  "manifest_version": "1.5.0",
  "release_notes": "Adds the call-prep command.",
  "created_by": { "type": "api_actor", "api_key_id": "apikey_01Nq9vN6rT2zH7uW4bX5mR8s" },
  "reach": "remote"
}
```